**Questions and answers: usage, cost and compliance on Claude Team and Enterprise plans**

The answers reflect Anthropic's announcement of August 20, 2025.

**How much usage comes with a seat?**
According to Anthropic, Claude seats include enough usage for a typical workday.

**What happens when someone needs more than that?**
An admin can turn on extra usage, which is usage beyond what the seat includes. It is enabled for individual users and priced at standard API rates.

**Can extra usage be limited?**
Yes. The admin sets the maximum that each user can spend on extra usage. Anthropic's stated intent is that users get flexibility and admins get predictable billing.

**Are spend caps only for Enterprise customers?**
No. Granular spend caps are included in both the Team and the Enterprise plan. The two plans also share self-serve seat management and usage analytics for Claude Code, Anthropic's coding agent.

**What is the Compliance API for?**
It is meant to help Enterprise organizations meet regulatory requirements by giving programmatic access to Claude usage data and customer content. Compliance teams can use it to build systems for continuous monitoring and automated policy enforcement.

**What can an administrator do with the Compliance API?**
An administrator can bring Claude data into existing compliance dashboards, have potential issues flagged automatically, and use selective deletion to manage data retention.